An old deployment script may have loosened permissions on a build server that Fatima administers. Claude Desktop SSH remote sessions to it fail with `Couldn't start Claude Code on <host>`, which points to `/etc/claude-desktop-ssh/settings.json`. She has ruled out a contents-only problem and a file system problem. The text under **View details** mentions the mode of `/etc`.

When the details mention the owner or mode of `/` or `/etc`, Fatima first checks whether an account other than root owned that folder or could write to it. If so, she treats the host as compromised and stops the repair.

Otherwise, she fixes the owner and mode of that folder alone, without `-R`. She leaves every other folder that the details name as it is, and never runs `chown` or `chmod` on the existing settings file. She then checks whether `/etc/claude-desktop-ssh` needs replacing.